**A leftover API key takes priority over the admin token**

Suppose a developer's machine already has an API key exported, and the developer then adds an `org:admin` access token to script customer-owned storage for Enterprise Frontier Safeguards (EFS, beta). Given both credentials, an Anthropic SDK picks the API key, yet these Admin API requests call for the token. Two environment changes fix it: put the token in `ANTHROPIC_AUTH_TOKEN`, and remove the key from the environment with `unset ANTHROPIC_API_KEY`.